**Q: How does the claude-for-manufacturing quality register track repeat problems, and what should I make of an empty "previous fix held" value?**

Three fields in the quality register record cover history, and `ncr-writeup` writes all of them. `recurrence` is required and carries the value from the nonconformance report (NCR) unchanged. `prior_ncr_refs` is a list of strings taken from the NCR's `related_records`. `previous_fix_held` is a boolean or null, and it is null when there is no prior record or no searchable history. A null there is never read as true, so it gives no evidence that an earlier fix worked. A first occurrence looks like this:

```yaml
recurrence: first_occurrence
prior_ncr_refs: []
previous_fix_held: null
```